**Can I get only Claude's progress updates, without the reasoning text?**

*I'm building a status line for an agent on the Claude Messages API. `"summarized"` mixes everything together.*

The `"updates"` value of `thinking.display` fits this case. It leaves reasoning blocks empty and puts summary text in progress update blocks, so the thinking text you receive is the progress updates.

```json
{"thinking": {"type": "adaptive", "display": "updates"}}
```

This value is in beta, and the request needs the `thinking-display-updates-2026-08-18` beta header.

The mixing you noticed is how `"summarized"` works: it fills both block kinds with summary text and offers nothing to tell them apart. Moving to `"updates"` changes only the text in the blocks, and has no effect on what Claude generates or what you pay.